Two situations justify more thinking than the default `high` effort gives on Claude Fable 5.2. In the first, your toughest coding or agentic job runs for a long time and your own measurements show better results with deeper thinking; the level to choose is `xhigh`. In the second, you want to learn the model's ceiling, or you have an unusual task where neither elapsed time nor token use is a concern; that case calls for `max`.